**One word in the error, and what to change**

A ferry operator's timetable assistant starts getting 400s right after a developer adds `fallbacks` to its requests. The error details contain only `["fallbacks"]`.

The assistant continues conversations through message threads (beta on the Claude API, header `message-threads-2026-08-12`), and this is `error.details.unsupported` on a `thread_unsupported_request` error. The value `fallbacks` says that the request sets `fallbacks` and that the organization can't use it with threads. Remove the field or stop sending `thread`. Two other values also point at the request itself:

- `cache_control`: the request has more than 4 `cache_control` breakpoints.
- `context_management`: the request uses context management or compaction in a form that threads don't support.

The values `hipaa` and `inference_hooks` refer to organization settings. The list can grow, so when an unfamiliar value arrives, send the full conversation without `thread`.